The `max_uses` cap on the Claude Messages API advisor tool (beta, type `advisor_20260301`) limits how often an executor model consults its advisor model across a whole turn. One turn can cover several requests. A request continues the current turn if it resumes after `pause_turn`, or if its last message holds only `tool_result` blocks. Advisor calls made in the turn's earlier requests count against the cap. Resuming with a resumption token is the exception: the cap then applies per request.